**Alternating between repository and archive checks gains nothing**

Six repository validations and four archive validations in one minute use up the whole allowance, because the two marketplace validation endpoints of the Plugins API (Claude Enterprise) draw on a single limit of 10 requests per minute. Each call also spends one of the organization's 300 reads. Neither check waits for the body: both happen before it is read. To track the tighter limit, read the `anthropic-ratelimit-requests-*` headers, remembering that on a `429` they show the limit that did the refusing, which may be the read limit.